The Cube MCP server, shown in the Claude marketplace under Cube Software, lists nine creation and action tools for Claude. Seven begin with `create_`: `create_dashboard`, `create_dimension`, `create_formula`, `create_planning_table`, `create_tag`, `create_task` and `create_workflow`. The other two are `duplicate_scenario` and `initiate_import`. The server connects Claude to a customer's data in Cube, a financial planning and analysis platform.